**Is the Prompt Engineering Interactive Tutorial the first thing I should take in anthropics/courses?**

It sits second in the suggested order, after Anthropic API fundamentals. Anthropic's Prompt Engineering Interactive Tutorial states its purpose as giving learners "a comprehensive step-by-step understanding of how to engineer optimal prompts within Claude." The repository's main README describes it in similar terms, as a comprehensive step-by-step guide to key prompting techniques. API fundamentals precedes it and covers working with the Claude SDK, while Real world prompting comes after it and shows how to incorporate prompting techniques into complex, real world prompts.